**Decision guide: context editing, compaction or a prune for a Claude Sonnet 5 agent?**

An agent on the Claude API accumulates context as it works, and three context lifecycle levers act on that growth. Context editing clears tokens once the prompt passes a set size, keeping recent tool uses. Compaction triggers at a set count of input tokens. The prune rewrites search results that exceed a size threshold. Anthropic added each lever, one at a time, to an issue-triage agent on Claude Sonnet 5 that already used prompt caching and input trimming (image resizing and tool search). A change under 10% counted as no change.

**If your runs are short**, none of the three paid in this test. The 20-issue job cost $0.42 USD a run with no lever.
- Context editing raised the cost by 73%.
- Compaction fired once, near the end of each run, and cost 7% less, which counts as no change.
- The prune rewrote nothing, because no search result was longer than its 2,000-character threshold.

**If your runs are long**, test the prune and compaction first. The long variant cost $1.09 USD a run with no lever.
- The prune cost 39% less.
- Compaction cost 32% less.
- Context editing cost 4% more.

**Compare your thresholds with the tested ones**, because they differed by job.

| Setting | 20-issue job | Long job |
| --- | --- | --- |
| Context editing starts when the prompt passes | 20,000 tokens | 50,000 tokens |
| Context editing clears at least | 2,000 tokens | 40,000 tokens |
| Compaction triggers at | 50,000 input tokens | 80,000 input tokens |

On both jobs, context editing kept the three most recent tool uses. All figures are means of three runs with thinking at the model's default.